**`handleApiResponse`**

`handleApiResponse(response)` is an error-parsing pattern in the common-errors reference of the partner-built Zoom plugin for Claude. When `response.ok` is false, it parses the JSON error body, logs the HTTP status, logs each `field` and `message` if `error.errors` is an array, and throws an Error formatted as `${error.code}: ${error.message}`. Otherwise it returns the parsed JSON.

```javascript
async function handleApiResponse(response) {
  if (!response.ok) {
    const error = await response.json();
    
    console.error(`API Error ${response.status}:`, error);
    
    // Check for validation errors
    if (error.errors && Array.isArray(error.errors)) {
      error.errors.forEach(err => {
        console.error(`- Field "${err.field}": ${err.message}`);
      });
    }
    
    throw new Error(`${error.code}: ${error.message}`);
  }
  
  return await response.json();
}
```